The improve-big-cartel-product-pages skill ships with the BigCartel Sales & CRO Skills - Automations.app plugin in the Claude marketplace. It works on product-page conversion in Big Cartel shops and is meant for artists, makers and independent shops. The elements it covers are photos, variants, sizing, price, stock and accurate product copy.